A loan recommendation produced jointly by three different AI models is much harder to audit than one made by a single agent following clear decision criteria. When auditors, regulators or executives will ask why a specific decision was made, the system's behavior has to be predictable and traceable. For that reason, work with high control requirements (financial transactions, regulatory compliance, safety-critical operations) should begin with a single agent or a sequential workflow, according to the guide "Building Effective AI Agents" from Anthropic.